Claude Security projects in Claude Enterprise organizations had, for the most part, moved automatically to the latest version of the product when the earlier version was retired, as Anthropic's Claude changelog reported on November 23, 2026. The move did not cover everything. Some projects stayed behind, and archived projects were among them. Anthropic tells customers whose project has not moved to contact their account team.